A student making a first open-source contribution wants to know which checks to run on his laptop so that the automated build doesn't reject his change. He also worries that running the tests might hit the live Claude API.

For anthropics/anthropic-sdk-typescript, the `CLAUDE.md` contributor guide names the two scripts that CI (the automated checks on each change) runs, and says to run them before pushing:

```sh
./scripts/lint
./scripts/test
```

While he is still working, he may call the tools behind those scripts directly for a quick, targeted check. The scripts remain the step to run before the push, because they are what CI itself executes.

His second worry is answered too. Nothing in a default run calls a real endpoint. A test that does call one is skipped unless an environment variable turns it on.